A finished async tool's result has three possible destinations on the Claude Messages API. After a slow call is answered with `status: "running"`, Claude's response determines which one applies:

- Claude called `wait`: the result is sent together with the result for the `wait` call.
- Claude called other tools: the result goes in the next message that the application sends once the work is done.
- Claude ended its turn: the result goes in a new `user` message.